**`spend.metered` events with neither group field**

A `spend.metered` event is the Claude apps gateway's audit record of a request that counts toward spend. When it has no `billing_group` field and no `billing_group_ignored` field either, check three things on the developer's side. First, confirm that they have set `attributionProject`, the Claude Code setting that names their group. Second, confirm that they run Claude Code v2.1.327 or later. Third, confirm that they trust the repository's folder, since a repository file like this `.claude/settings.json` applies only once the folder is trusted:

```json
{
  "attributionProject": "payments"
}
```